The message object is what the Claude Messages API returns with HTTP status 200. In Anthropic's example for the beta endpoint, it has `"type": "message"`, `"role": "assistant"` and an `id` that begins with `msg_`. Its other fields are `content`, `model`, `stop_reason`, `stop_sequence`, `stop_details`, `usage`, `container`, `context_management`, `diagnostics`, `incomplete_content` and `input_transformations`. An excerpt follows.

```json
{
  "id": "msg_013Zva2CMHLNnXjNJJKqJ2EF",
  "content": [{"citations": null, "text": "Hi! My name is Claude.", "type": "text"}],
  "model": "claude-opus-5-5",
  "role": "assistant",
  "stop_reason": "end_turn",
  "type": "message"
}
```